The session's event stream is where you follow workflow runs in Claude Managed Agents (beta). A workflow run is the execution of a program that an agent wrote to run many agents, and the server executes it in the background. Stopping a run goes through the agent: you ask the agent to stop it.